**`SELF_HOSTED_RUNNER_MAX_LIFETIME_GRACE_MS`**

`SELF_HOSTED_RUNNER_MAX_LIFETIME_GRACE_MS` controls how long the Claude Code self-hosted runner waits once a session reaches its `--kill-session-after-min` limit. During the wait, a running turn can finish or the release can complete; afterward the runner terminates the session. The default is `900000` milliseconds, or 15 minutes. The runner, which executes cloud sessions on your hosts, takes this setting from the environment only. Self-hosted environments are in public beta on Team and Enterprise plans.